`user.message` is optional input for a Claude Managed Agents (beta) session that has been given an outcome, an end result scored by a grader against a rubric. Sent while the run is in progress, the event directs the agent's work. If none is sent, progress continues anyway: the agent works toward the outcome by itself and keeps iterating until it succeeds or has no iterations left.